The 2026 State of AI Agents Report found that 88% of organizations expected their investment in AI agents to deliver measurable financial impact in the future. Confidence rose with size: 79% of startups and small and medium-sized businesses (SMBs), 87% of mid-market companies and 93% of enterprises agreed. The report concluded that organizations had moved past the proof-of-concept phase, shifting the conversation from "should we invest?" to "how do we scale what's working?"